**Q: For a planning doc, I need the complete list of cloud add-on packages for Claude's Java library. How many are there, and are any pre-release?**

The Anthropic Java SDK has five cloud platform artifacts, and one of them is marked beta:

- `anthropic-java-vertex`
- `anthropic-java-bedrock`
- `anthropic-java-foundry`
- `anthropic-java-aws`, which is for Claude Platform on AWS
- `anthropic-java-google-cloud`, which is in beta and is for Claude Models on Google Cloud (Anthropic managed)

Two pairs are easy to mix up. `anthropic-java-aws` is a separate artifact from `anthropic-java-bedrock`, and `anthropic-java-google-cloud` is separate from `anthropic-java-vertex`, so record the exact platform name in your plan. Whichever one matches your platform goes into the build beside `anthropic-java`, at the same version as that library.